# Reading orchestrator log lines about a spawn-runner hook

In a Claude Code self-hosted environment (public beta, Team and Enterprise plans), the orchestrator runs a `spawn-runner` hook to start runners on demand and logs what happens to it. Two messages concern processes that the hook started, and this guide matches each to its cause.

**`timed out after 60000ms, sending SIGTERM to process tree`**

The `60000` is `--hook-timeout` in milliseconds, and 60 seconds is the default. Two situations produce the line.

- *The hook is still running.* If the line shows up on every spawn request, each runner stops about one timeout after its hook starts, and the hook runs again for the same session, look for a hook that waits on its runner. Running `claude self-hosted-runner` on the orchestrator's host in the foreground, or following it with `wait`, keeps the hook alive until the deadline. The orchestrator then stops the hook, the runner and the session's Claude process, ending any turn still under way.
- *The hook had exited, on a version before v2.1.305.* Those versions let a finished hook reach `--hook-timeout` while a process it launched held the hook's stdout or stderr. The **Activity** tab showed `spawn-runner hook timed out after 60000ms`, or the hook's final stderr lines, as the failed session's spawn error.

**`exited, but a process it started still has the hook's stdout or stderr open`**

This line appears about a second after the hook exits and points to a background process whose output was not redirected to a file. Up to 64 KB more of that output follows under `[runner:hook:spawn-runner:after-exit jti=<order id>]`, and the remainder is dropped. The process's writes to those streams begin to fail once the orchestrator exits.